`.last_review_session` is the session file that `scheduled_review.py`, the Python script of the Claude Cookbook scheduled repository reviewer, keeps beside itself in its service directory so that each run can resume the last Claude Agent SDK session. A long-lived session gathers context by design, which grows cost and can anchor the reviewer on old conclusions. Delete the file on a regular schedule, weekly or whenever the repository changes shape. The next run then reviews cold and rebuilds the baseline. With the service directory at `/srv/reviewer`:

```
rm /srv/reviewer/.last_review_session
```